Why leading engineering teams choose Claude for production environments is the question behind a joint session from Anthropic and the app development platform Lovable. Anthropic describes that session as a technical deep dive and offers it as an on-demand webinar among its resources on claude.com. Its full title is "Building for production ready use-cases: How Lovable scales with Claude".